Token polling is Step 3 of Zoom's device flow for devices without browsers, as laid out in the zoom-oauth skill of the partner-built Zoom plugin (anthropics/knowledge-work-plugins). The app repeats this request at the `interval` returned with the device code, 5 seconds, until the user authorizes:

```bash
POST https://zoom.us/oauth/token?grant_type=urn:ietf:params:oauth:grant-type:device_code&device_code={DEVICE_CODE}

Headers:
Authorization: Basic {Base64(ClientID:ClientSecret)}
```

After authorization, the response includes an `access_token` and a `refresh_token`.